The Claude API, Claude Platform on AWS, and Claude Models on Google Cloud (Anthropic managed) share the same availability for parallel tool use, the feature that lets Claude call more than one tool in a response. Through the Messages API, its status on these three platforms is Available, for all models. Through Managed Agents it also covers all models, but its status is Beta.